**Q: Writing my first skill for Claude Code. Is it `display-name`, `display_name` or `displayName`? And what happens if I botch the YAML at the top?**

Any of the three spellings works. Claude Code 2.1.186 (June 22, 2026) made the skill frontmatter keys `display-name`, `default-enabled`, `fallback` and `metadata.*` accept kebab-case, snake_case and camelCase. Frontmatter is the YAML block at the top of a skill's `SKILL.md` file. The flexibility was announced for those keys specifically.

The same release changed what happens with malformed YAML frontmatter. Claude Code began loading the skill body with empty metadata instead of failing silently. A skill that loads can therefore still have broken frontmatter, so check the YAML if values such as the display name seem to be ignored.